`browser_toolset_20260801` is the `type` of the browser use client toolset in the Claude Messages API, a single `tools` entry that declares a fixed set of member tools which your application runs. This entry enables one member and marks a prompt-cache breakpoint:

```json
{
  "type": "browser_toolset_20260801",
  "configs": {
    "javascript_exec": { "enabled": true }
  },
  "cache_control": { "type": "ephemeral" }
}
```

The `configs` key is the member name, `javascript_exec`. `cache_control` sits on the entry, not inside `configs`, and there is no `name` field.